**I already denied a connector request with the Claude API but forgot to block the connector. Will a second deny call just fail?**

It won't. While the Connector Request is `denied`, the Deny Connector Request call is accepted as a retry. On that retry it sets the block if `block` is true and no block is set yet. The block is a Connector Request Block, which means members can no longer ask for that connector. Send `POST /v1/organizations/connector_requests/{directory_connector_id}/deny` again with this body:

```json
{ "block": true }
```

An `approved` request behaves differently and returns `400` with `connector_request_approved`. The endpoint is in the beta Connectors API for Claude Enterprise organizations without HIPAA readiness enabled, and it requires `anthropic-beta: ce-connectors-2026-09-16`.